**Troubleshooting week-ahead meeting briefings in Claude Cowork**

These entries cover the workflow in which Claude Cowork reads next week's calendar and drafts context and an agenda for each meeting.

**The Productivity plugin isn't available.**
If an admin manages plugins and this one hasn't been made available yet, skip the plugin step. The plugin is only a starting point, and a written week-ahead prompt works without it.

**Claude isn't working with one of your tools.**
Check whether that tool has a connector. Claude works directly with your systems through connectors, and each tool you want it to use needs one added. You control the permissions and access, so review those too.

**The briefs read as generic.**
Look at whether your prompt says where the context should come from. Spell out the sources: the last time you met, related Slack threads, attached docs and open items you owe. With those named, Claude knows exactly what to pursue for each meeting and the brief is grounded in that material.

**The draft doesn't look or sound like your own agendas.**
Put an example you like into the working folder, which is the folder you pointed Claude at for this task. Claude matches the structure and voice of that example.

**You can't tell which parts of the draft to check.**
Add "flag anything you're not confident about" to the prompt. The flagged items tell you where to begin your review.